**Q: Surely CMEK is invisible at runtime? Encryption is fast, so I wasn't planning for any slowdown when Anthropic reads or writes our stored data.**

Allow for a little. The added time comes from a call to your cloud. Under customer-managed encryption keys (CMEK), Anthropic encrypts stored data with data keys, and your key wraps (encrypts) those data keys. Since your key never leaves your key management service (KMS), Anthropic has to ask the KMS to wrap or unwrap a data key in order to write or read data.

Each wrap or unwrap is a round trip to your KMS, and those trips can add a little latency to reading and writing stored data.